# Decision guide: which Claude for Government defaults to change

Several Claude for Government releases added or changed settings whose defaults an administrator should check. These questions sort them.

**Should Claude Desktop let computers go to sleep?** Release 2026.12.04.1 added **Keep awake** under **Config > Product availability**, on by default. Turning it off stops Claude Desktop 2.7032.0 or later from keeping computers awake.

**Should Quick Entry offer content from other apps?** Quick Entry is the message box that opens over other apps on Mac. The same release added **Sharing files open in other apps** and **Screenshots of the screen and other apps**, both on by default. With them off, Claude Desktop 3.6556.1 or later stops offering other apps' files and screenshots in Quick Entry.

**Can members do without the optional extras?** **Block nonessential services** arrived on the **Config** page in release 2026.11.24.1, off by default. Switching it on costs members optional Claude Desktop features such as connector widgets, connector and website icons, and some file previews.

**Who delivers new Claude Code versions?** A breaking change in 2026.11.24.1 extended **Block automatic updates** to the Claude Code command-line tool, but only in organizations whose **Config** page has a **Claude Code** section. If the setting is on there, `claude update` and `claude install` install nothing, and new versions should go out through a package manager.

**How long may a session sit idle?** Release 2026.11.24.1 lowered the default **Session idle timeout** from 24 hours to 12. A tenant that already existed and was on the default kept 24 hours as a saved value, which the Compliance API shows as a change by Anthropic. It stays until an administrator changes it or selects **Reset to default**, which gives 12 hours.